**I passed `limit=10` when listing our org's members in Python and got 43 people back. Is the parameter broken?**

The parameter is working as designed. In the Python SDK for the Claude API, the Admin API (the endpoints that manage your Anthropic organization itself) lists members through `client.beta.organization.users.list(limit=10)`. The object it returns fetches further pages on its own as you iterate, so `limit` controls how many members arrive per page, and the loop continues until all of them have been read.

```python
for user in client.beta.organization.users.list(limit=10):
    print(f"{user.id}: {user.email} ({user.role})")
```

With 43 members, that loop prints 43 lines. To stop after ten, count in your own code and break out of the loop. The `client.beta.organization` accessor is in SDK releases from August 26, 2026 on.